David Eckstein, a Chief Financial Officer, and Alexa Vignone, a President and Chief Revenue Officer, gave testimonials about Salesforce in Claude on Anthropic's Claude for sales page. Eckstein said his company's sellers "turn live data into meeting briefings in seconds instead of hours" and that every new rep starts with a full picture of the law firms the company serves. Vignone said sellers can start the day with the pipeline review already done and the account history already there, and that the time goes straight back into customer conversations.